`id` and `name` are two read-only String attributes on each entry that the `anthropic_rbac_groups` data source of the Anthropic Terraform provider returns in `items`. The first holds the ID of the RBAC (role-based access control) Group. The second holds the group's name, which carries a caveat in the schema: "Not uniqueness-enforced." A name therefore does not necessarily point to only one group.